**`close()` on the Query interface in the Claude Agent SDK for TypeScript**

`close()` was added to the Query interface in version 0.2.15 of the Claude Agent SDK for TypeScript. The method served to forcefully terminate a running query. Version 0.2.15 included one other addition besides this method, which was support for notification hooks.